Control characters, format characters, U+2028 (line separator) and U+2029 (paragraph separator) cannot appear in the new name given to a Managed Agents memory on Amazon Bedrock. That name also has to use Unicode Normalization Form C and fit within 1,024 bytes, and its minimum length is 2, as in `/a`. An application that builds names from user input should check them against these limits before passing them as `path` to the beta Update a Memory endpoint, `POST /anthropic/v1/memory_stores/{memory_store_id}/memories/{memory_id}`.